**Cleared turn-scoped messages still obey placement rules**

A turn-scoped system message (`clear_at: "next_user_message"`; Claude Messages API beta, header `mid-conversation-system-clear-at-2026-08-21`) renders nothing once cleared, yet it remains subject to the placement rules for system messages that carry content. An `assistant` turn must come between it and the next `user` message. This sequence lacks one and returns a 400 error:

```json
[
  { "role": "user", "content": "Plan the release." },
  { "role": "system", "clear_at": "next_user_message", "content": "Keep it short." },
  { "role": "user", "content": "Add a rollback step." }
]
```